Channel name rules are two pattern lists in the Claude Tag admin console, located under Advanced on the organization-wide Slack page and on each workspace's page. The first list, blocked channel patterns, keeps Claude Tag out of Slack channels whose names match a pattern. The second list, auto-join channel patterns, adds Claude Tag to new public channels whose names match.